Lena, a technical writer, has the headings for her agent's instructions but doesn't know what shape the content under each should take. Should duties be prose? How much detail belongs under quality?

The core structure in `system-prompt-design.md`, a reference in the plugin-dev toolkit of Anthropic's claude-plugins-official repository, answers heading by heading. Responsibilities form a numbered list with the main task first and supporting tasks after it. The process is also numbered, and its steps are concrete. Quality standards are written with specifics. Every edge case, meaning an unusual situation the agent may meet, is paired with a specific way of handling it.

```markdown
**Your Core Responsibilities:**
1. [Primary responsibility - the main task]
2. [Secondary responsibility - supporting task]
3. [Additional responsibilities as needed]

**Edge Cases:**
Handle these situations:
- [Edge case 1]: [Specific handling approach]
- [Edge case 2]: [Specific handling approach]
```

Lena can follow these shapes directly.